# The Revenue Accelerator Reference in the Zoom Plugin

The Zoom plugin is a partner-built Claude plugin for planning, building and debugging Zoom integrations, and it lives in the anthropics/knowledge-work-plugins repository on GitHub. Among the reference files of its rest-api skill is `revenue-accelerator.md`, an inventory of the endpoints that make up the Zoom Revenue Accelerator API. The file describes itself as authoritative and mirrors the OpenAPI document that the official Zoom API Hub publishes for this product area.

Two addresses anchor the inventory. The canonical OpenAPI JSON is found at https://developers.zoom.us/api-hub/iq/methods/endpoints.json, and the base URL for the API is `https://api.zoom.us/v2`.

By the plugin's count, the API has 75 endpoint operations spread over 51 path templates. An operation is one HTTP method on one path, so a single path can carry more than one operation. The operations are grouped under 6 tags:

| Tag | Operations |
|---|---|
| Accounts | 2 |
| Conversations | 34 |
| CRM | 12 |
| Deals | 8 |
| ScheduleMeetings | 1 |
| Teams | 18 |

These totals include deprecated operations. In the Accounts and Conversations tags, two path prefixes appear side by side. Each endpoint that begins with `/iq/` carries a "[Deprecated]" label, and each has a counterpart beginning with `/zra/` that carries no such label. The deprecated `/iq/conversations`, for example, is matched by `/zra/conversations`. The 34 Conversations operations therefore divide into 17 deprecated entries and 17 current ones, and the 2 Accounts operations form a single pair of this kind.